Claude Desktop is an interface for accessing Claude, Anthropic's AI model, and it is the desktop option among the five that exist. It is offered alongside Chat (claude.ai), Claude for iOS, Claude for Android, and the Claude Console / API. Claude Desktop is its own entry in that group, separate from the Chat interface at claude.ai and from the two mobile apps.